**Q: We have several Anthropic organizations. Which one should generate the profiles and links for customers applying for zero data retention?**

Usually it's the organization that serves your end customers. Whichever you pick, the organization that creates user profiles and enrollment links for end-customer zero data retention (ZDR) applications on Claude Platform must meet three requirements. It must be on the Claude API, it must be set to **Customer use** in the Verification Portal, and it must be without HIPAA readiness. An organization with HIPAA readiness therefore can't fill this role. If none of your organizations meets all three, ask your account team.